**Hi all, I'm fairly sure I'm an admin, but Anthropic's Verification Portal greets me with “Admin access needed” when I go to link our cloud account. Any idea what I'm missing?**

Begin with which organization you're signed in to. It has to be the one you intend to link the cloud account from, and if it's a different one, open the portal in the correct organization.

If the organization is right, your role decides the next step. Someone whose role is allowed to link accounts should click **Try again**. If yours isn't such a role, hand the task to a person who does have it and ask them to link the account.